A problem that looks easy, or one that looks hard, is no reason to drop, combine or rearrange steps of the protocol. Nor is anyone available to answer questions, so the work has to proceed unattended through to the finish. What remains is exact execution of the steps, orderly files, and action on the single mechanical verdict printed by a bookkeeping script. These are the instructions that `siege`, a skill in the math-proof plugin for Claude Code, gives to the session acting as orchestrator.